**`[settings]`, `[plugin:<name>]` and `[skill]` labels in Claude Code prompts**

`[settings]`, `[plugin:<name>]` and `[skill]` are labels that Claude Code adds to the permission prompt when a `PreToolUse` hook returns `"ask"` as its `permissionDecision`. `[settings]` marks a hook from any settings file or from agent frontmatter. `[plugin:<name>]` marks a plugin's hook. `[skill]` marks a hook defined in skill frontmatter. The label helps the user understand which configuration is requesting confirmation.